**Q: My understanding is that Zoom can reach my S3 bucket either with a key pair or with an IAM role, and the role is the more secure choice. Have I got that right?**

Yes. Zoom Video SDK BYOS (Bring Your Own Storage), which saves cloud recordings directly to your Amazon S3 bucket, offers those two authentication methods.

AWS Access Key is the simpler one. You enter your Access Key ID and Access Secret Key, Zoom encrypts these values, and you click Save. Cross Account Access is the option that the BYOS guide in the Zoom plugin for Claude labels more secure. It uses an IAM role in your AWS account, which you set up with a policy and a trust relationship. The guide's security practices recommend Cross Account Access over access keys when possible.